The Admin API's project tag endpoints, in beta for eligible Claude Enterprise organizations, respond with a `404` error when the requested claude.ai project has been deleted. They give the same status for a project that belongs to another organization. Project tags are labels, such as `cost_code` set to `CC-4410`, that an organization puts on its projects to classify usage and cost. An archived project is a separate case, because its tags remain readable and settable.